**Stopping a skill's embedded shell lines before they run**

Marek looks after tooling for forty engineers who trade skills and commands for Claude Code. Some of those files contain shell commands written inline. He reads each file by hand and would prefer an automatic check at load time.

The fitting tool is a hook, which Claude Code runs when a named event occurs. Claude Code 2.1.332 (November 25, 2026) added the `PreSkillShellCommand` hook event, which can refuse the inline shell commands of a skill or command as it loads. Marek can put his check on that event in a settings file.

Versions matter for the rollout. On Claude Code 2.1.331 and older, a settings file that names `PreSkillShellCommand` opens a dialog at start. Before sharing the file, Marek asks each engineer to run `claude --version`, so that he knows who would see that dialog.